**I assumed search indexes always live under the vendor's key. Is that true for Claude Enterprise when we bring our own?**

That assumption is wrong for new and changed content. With a customer-managed encryption key (CMEK) on Claude Enterprise, chats and project files that are added or updated after your key takes effect are indexed for search under your key. The key takes effect up to a day after you add it.

Older material is the case where your assumption holds. Content that was indexed before your key took effect stays under Anthropic's key until it's updated or deleted, and revoking your key doesn't lock it. An older chat or project file that someone updates once the key is in effect gets indexed under your key.